Tomás, a retail analyst, spends afternoons in a loop: ask for analysis code, run it, read the result, describe it back, get a revision. He wants the back-and-forth to happen without him acting as the go-between.

Anthropic's code execution tool, a beta feature of the Anthropic API announced on May 22, 2025 together with Claude Opus 4 and Sonnet 4, is meant for this. According to Anthropic, with the tool Claude can load datasets, generate exploratory charts, identify patterns and iteratively refine its outputs based on execution results, all within a single interaction. Because Claude sees what the code produced when it ran, it can revise its work from those results. Anthropic says this lets Claude handle complex analytical tasks end-to-end rather than just suggesting code for the developer to run separately.